**Replaying a conversation from a different account**

A service might continue one conversation through a second, unlinked account. The Claude API call goes through, but any `thinking` block that Claude Sonnet 5.5 produced under the first account is removed before it reaches the model, while blocks from earlier models are unaffected by the account change. Setting `prefix_mismatch_behavior` changes nothing, since that field governs edits to the history and none occurred. The cause is that Claude Sonnet 5.5 blocks are tied to their producing account and accounts linked to it.